Graham is finance director at a paving company, and he approves the hours his team spends on bids. When a salesperson tells him that a chat assistant found a township planning road repairs, his first reply is, "Show me where it says that."

The salesperson was using Civic IQ, a listing in the Claude marketplace that searches government data for companies selling to US state and local government. Its listing speaks to Graham's concern directly: "Results link to the source document, so every answer can be checked." That statement is the Civic IQ listing's own claim about the product.

In practice, the salesperson asks a plain-language question inside Claude, Civic IQ returns results, and those results carry links to the documents behind them. Graham can follow the link for the township result and read the underlying document himself before he commits any staff time.